One ticket asks a mobile team's coding agent to tidy a single function that is already in view. The next ticket asks it to read every screen file in the app and list hard-coded strings. The developer wants the first job done directly and the second one divided up.

A short policy in the prompt can cover both cases. Claude Opus 4.8 tends to spawn fewer subagents (helper agents that take on delegated work) by default, and explicit guidance steers when it uses them. Anthropic's toy example for a coding use case reads:

```text
Do not spawn a subagent for work you can complete directly in a single response (e.g. refactoring a function you can already see).

Spawn multiple subagents in the same turn when fanning out across items or reading multiple files.
```

The tidy-up ticket falls under the first rule. The hard-coded-string search means reading multiple files, so it falls under the second.